**Q: Is there anything Claude Fable 5.1 can't act as advisor for? I was told it's universal.**

It's close to universal, with two gaps. The advisor tool, in beta on the Messages API, pairs an executor (the model performing the task) with an advisor (the model it consults). Claude Fable 5.1 (`claude-fable-5-1`) and Claude Mythos 5.1 (`claude-mythos-5-1`) are valid advisors for every executor in the compatibility lists except Claude Fable 5.2 and Claude Mythos 5.2.

This Python definition therefore works with executors ranging from Claude Haiku 4.5 to Claude Opus 5.6 and Claude Mythos 5.1:

```python
tools = [
    {
        "type": "advisor_20260301",
        "name": "advisor",
        "model": "claude-fable-5-1",
    }
]
```

Under a Fable 5.2 or Mythos 5.2 executor, the same definition gets a `400 invalid_request_error` naming the pair.